**Q: Our company already has a commitment with Anthropic. If we want AirOps, can that count toward it, or is it a completely separate purchase?**

It can count. The AirOps AI Marketing Platform is available through the Claude Marketplace, and an organization with an existing Anthropic commitment can apply that commitment to it. The condition is that the commitment already exists. The Claude Marketplace listing puts it as follows: "If you have an existing Anthropic commitment, you can apply it here." For working out how to buy, the listing invites you to contact the team "to find the right path for your organization."